**Annotated setup script for an Access Transparency log verifier**

The script below gathers the inputs for verifying the Access Transparency transparency log, a beta feature of the Compliance API for eligible customers. The log is an append-only record of Access Transparency events, and a checkpoint is the signed statement that commits to its contents.

```bash
# ANTHROPIC_COMPLIANCE_ACCESS_KEY is already set in the environment.
ORG_UUID="25f6429a-3293-49bf-afed-cb312911554b"   # illustrative; copied from the Console
EXPECTED_ORIGIN="axt.anthropic.com/${ORG_UUID}"
SAVED_CHECKPOINT="/var/lib/log-verifier/last-checkpoint.txt"

curl --fail-with-body -sS \
  "https://api.anthropic.com/v1/compliance/transparency_log/checkpoint" \
  -H "x-api-key: $ANTHROPIC_COMPLIANCE_ACCESS_KEY" \
  -H "anthropic-version: 2026-10-21"
```

**The key.** It is a Compliance Access Key holding the `read:compliance_activities` scope, sent in `x-api-key`. The example assumes an organization-level key.

**`ORG_UUID`.** A person copies this from `platform.claude.com/settings/organization` in the Claude Console. The Activity Feed reports the same string as `organization_uuid`, yet the script does not fetch it from there. The UUID is what makes a checkpoint yours, so the API under verification cannot be the one to supply it.

**`EXPECTED_ORIGIN`.** The origin is the log's fixed name. The script builds it by joining the prefix and the UUID, and never reads it out of a response.

**`SAVED_CHECKPOINT`.** This path must be on durable storage, and it holds the last checkpoint that passed verification. With it, each run can establish that the log has been consistent since you started watching. Without it, a run speaks only for today.

**The headers.** Both are needed on every request under `/v1/compliance/transparency_log/`. An `anthropic-version` value that is empty or names an unavailable version brings a `400`, and so does calling from an organization whose Compliance API is not enabled.

The script stops at fetching. Schedule the full verification that builds on it to run once a day at minimum; an hourly schedule is also reasonable.